**Q: Opus 4.5 preserves thinking blocks across turns, so I assume anything numbered 4.5 does. Correct?**

No, the cutoff differs per family. Preservation starts at Claude Opus 4.5, Claude Sonnet 4.6 and Claude Haiku 5.5. Opus models before 4.5, Sonnet models before 4.6 and Haiku models through Haiku 4.5 behave the older way.

On those older models, sending a regular user message (not a tool result) with thinking enabled makes the Claude API strip previously cached thinking blocks from context. Prompt caching matches on the prefix, so the damage extends past the blocks themselves: every message after the first stripped block falls out of the cache. Claude Haiku 4.5 is the easy one to misjudge, since it shares a version number with Opus 4.5 but still strips.